**Archive folder versus Online Archive in the Microsoft 365 connector**

The Online Archive, also called the In-Place Archive, is a separate mailbox that Claude's Microsoft 365 connector doesn't search. Messages that a retention policy has moved there won't appear in results. The Archive folder inside your primary Outlook mailbox is different: Claude can search it, along with every other folder in that mailbox. To use a message from the Online Archive, move it back into a folder in your primary mailbox, or open it in Outlook and paste the content into your chat.